**Q: What config points Claude Desktop (third-party inference deployment) at GitHub's hosted MCP server?**

Add a standard remote entry to `managedMcpServers`, the list of MCP servers that you manage for your users:

```json
{
  "name": "GitHub",
  "url": "https://api.githubcopilot.com/mcp/",
  "transport": "http",
  "headersHelper": "/opt/org/bin/github-token"
}
```

This is the remote GitHub connector, which reaches the copy of github-mcp-server that GitHub hosts and works with github.com only. It authenticates with a GitHub personal access token, which the `headersHelper` executable supplies. The token travels only in request headers from the user's device.

Before rolling it out, check the endpoint URL, the supported authentication methods and the token scopes that your tools need against GitHub's github-mcp-server documentation at https://github.com/github/github-mcp-server, which is the authority for the hosted server.